**I'm an admin. Where do I cap spending and control access for Claude in Slack, and who pays for the usage?**

Both controls live in claude.ai admin settings. For Claude Tag, Anthropic's hosted Slack app, that is where access controls and spend limits are set. Usage is billed to the organization's usage balance. If you have run a Slack bot built on the Claude API, the setup differs: that bot calls the API with your team's key, and governance is something your team would have to build. Claude Tag includes governance and billing among the parts it takes care of, along with hosting, credentials and customization.